A marketing lead needs to know how much new sales opportunity each territory produced last quarter. She has never written a database query, and the analysts are busy until next week.

With Coefficient SuperAgent, a data agent available in the Claude marketplace, she asks in plain language. The listing's own example is close to her question: "What was new pipeline by region last quarter?" According to the listing, SuperAgent answers such questions the way the company's data team would give them, "with the lineage to prove it." Lineage here means the trail behind the number: for every answer, SuperAgent shows which source data it queried and which filters and calculations it applied.